**Dose modification rules in the clinical-trial-protocol skill**

Anthropic's anthropics/healthcare repository contains the clinical-trial-protocol skill, a Claude Code skill that drafts preliminary protocols for drug and device trials. Its intervention step, Step 3 (`references/03-protocol-intervention.md`), guides the writing of protocol Section 6.2, Dose Modifications, which is generated only when a drug requires such modifications.

*Reducing the dose.* Claude is told to lower the dose by one dose level for specified toxicities and to state the maximum number of reductions, typically 2-3 levels. A reduced dose is not re-escalated. When toxicity recurs at the lowest level, the drug is permanently discontinued.

*Stopping for good.* Five criteria end treatment permanently:

1. Grade 4 toxicity recurs after a dose reduction.
2. The participant cannot tolerate the lowest dose level.
3. A specific life-threatening toxicity occurs, from a list the protocol must supply.
4. Toxicity fails to resolve within the maximum hold period.
5. The participant or investigator decides to stop.

*Supporting the participant.* Supportive care is arranged by type of toxicity. Hematologic care covers indications for the growth factor G-CSF and transfusion thresholds. Gastrointestinal care covers antiemetics, antidiarrheals and nutritional support. Immune-related care, which applies to immunotherapy, covers corticosteroid protocols and additional immunosuppression. Organ-specific toxicities receive targeted management strategies.

*Re-challenge.* The draft also gives the criteria for giving the drug again after a toxicity resolves and the conditions in which re-challenge is contraindicated.

Protocols from the skill are preliminary and do not constitute FDA or IRB determination or approval.